Typos keep slipping into the permission field of a request form that an airline's crew-scheduling team uses to ask for Claude access. The form's maintainer wants to replace the free-text box with a fixed dropdown and needs the list of valid entries.

The field corresponds to `oauth_scope` on a federation rule in Workload Identity Federation. Federation swaps a JWT from your identity provider for a short-lived Anthropic access token, and the rule's scope decides which Claude API endpoints that token can call. There are five values:

- `workspace:developer` covers all non-administrative Claude API endpoints in the rule's workspace.
- `workspace:inference` covers the inference endpoints in the rule's workspace.
- `workspace:manage_tunnels` covers the MCP tunnels API.
- `org:admin` covers the Admin API.
- `flagged_messages:read` covers the Safety Cases API endpoint that reads a flagged message.

Three entries carry the `workspace:` prefix. The last two do not, so the dropdown should not add it to them.